**`too_many_connector_requests`**

`too_many_connector_requests` is an error code that List Connector Requests (`GET /v1/organizations/connector_requests`) in the Claude API can return, with HTTP status 400. The code appears in the response body as the value of `error.details.error_code`. The method can also return the API's general HTTP errors. List Connector Requests belongs to the Connectors API, which is in beta and available only to Claude Enterprise organizations.